**Lecture notes: learn three availability lists by subtraction**

Interleaved thinking lets Claude reason about a tool's result before acting again. It arrives as part of adaptive thinking, by default on the Messages API and permanently in Managed Agents. Three platforms that offer it through both APIs have lists that are easiest to memorize by starting with the longest one.

**Step 1: the full set, on the Claude API.** Eighteen models have the feature available, and the Messages API and Managed Agents share the list:

- Fable: Claude Fable 5, 5.1, 5.2
- Mythos: Claude Mythos 5, 5.1, 5.2 and Claude Mythos Preview
- Opus: Claude Opus 4.6, 4.7, 4.8, 5, 5.5, 5.6
- Sonnet: Claude Sonnet 4.6, 5, 5.5, 5.6
- Haiku: Claude Haiku 5.5

**Step 2: subtract one model.** Take away Claude Mythos Preview and seventeen remain. That is the list for Claude Models on Google Cloud (Anthropic managed), again for both the Messages API and Managed Agents.

**Step 3: subtract a whole family.** Take away all four Mythos entries and fourteen remain. That is Claude Platform on AWS, where the Fable, Opus, Sonnet and Haiku rows match the Claude API in both APIs.

**The footnote.** Claude Opus 4.5 and Claude Haiku 4.5 sit outside these counts. On all three platforms they appear only as a Messages API beta, and they interleave only with extended thinking, which is deprecated. They have no Managed Agents entry for this feature.